**Q: Someone told me there's an MCP server that lets Claude actually click through my running Vue app and take screenshots, and that it's Playwright. True?**

Yes. The claude-automation-recommender skill in the Claude Code Setup plugin recommends Playwright MCP, a Model Context Protocol server, for frontend projects that need browser automation, testing or screenshots. According to the skill, Claude can use it to interact with your running app, take screenshots, fill forms and verify UI behavior.

The skill suggests it for UI component testing in React, Vue or Angular apps, for end-to-end (E2E) tests that validate user flows, and for visual regression testing through screenshot comparisons. It also lists debugging UI issues, where Claude sees what the user sees, and testing forms with multi-step workflows.